**Packing author, version and department into a document title**

*I've been building titles like "Manual | v4 | Support team | Dana Ruiz" for the documents I send to the Claude API with citations on. They keep getting longer. Is there a cleaner spot for this?*

Use `context`. A document block's `title` has a length limit, which makes it a poor container for a growing list of attributes. The optional `context` field takes metadata either as ordinary text or as JSON serialized to a string. In Python:

```python
import json

document = {
    "type": "document",
    "source": {"type": "text", "media_type": "text/plain", "data": manual_text},
    "title": "Support Manual",
    "context": json.dumps({"version": 4, "team": "Support", "author": "Dana Ruiz"}),
    "citations": {"enabled": True},
}
```

Both fields reach the model, but citations can't point to either one. Only text in `source` is citable.